Every request from a greeting-card shop's verse writer begins with the same house style guide, about 600 tokens long. The developer set up prompt caching, which reuses a repeated prompt across requests, but on Claude Sonnet 5 the guide was too short to qualify.

Claude Sonnet 5 has a minimum cacheable prompt of 1,024 tokens. On Claude Opus 5.6 the minimum is 512 tokens, half as much, so the 600-token guide can be cached with no code change. The developer doesn't have to lengthen it with extra sample verses.

The minimum also drops to 512 tokens for applications moving from Claude Opus 4.8, 4.7, 4.6, 4.5 or 4.1. A threshold remains, though: the shop's separate 300-token prompt for envelope messages is still under the Claude Opus 5.6 minimum.